**Comparison: The Two Template Compliance Statements**

The clinical-trial-protocol skill in Anthropic's anthropics/healthcare repository offers two template texts for a protocol's Statement of Compliance, and Claude is instructed to select one. Both commit the trial to International Conference on Harmonisation Good Clinical Practice (ICH GCP). They differ in how they cite regulations, whose training they vouch for, and whether they include an assurance from the Principal Investigator.

| | Statement (1) | Statement (2) |
|---|---|---|
| US Code of Federal Regulations (CFR) | Lists 45 CFR Part 46, 21 CFR Part 50, 21 CFR Part 56, 21 CFR Part 312, and/or 21 CFR Part 812 | Refers to applicable US CFR without listing parts |
| Award terms | Not mentioned | Terms and Conditions of Award of a National Institutes of Health (NIH) Institute or Center (IC), to be specified |
| Who has completed Human Subjects Protection and ICH GCP Training | NIH-funded investigators and site staff responsible for the conduct, management or oversight of NIH-funded clinical trials | All personnel involved in conducting the study |
| Principal Investigator assurance | Not included | Included |

In statement (2), the Principal Investigator assures that the protocol will be neither deviated from nor changed without prior agreement from the Investigational New Drug (IND) or Investigational Device Exemption (IDE) sponsor and the funding agency, together with documented approval from the Institutional Review Board (IRB). One exception applies: action necessary to eliminate an immediate hazard to trial participants.

On IRB review the two texts agree. Each sends the protocol, informed consent form(s), recruitment materials and all participant materials to the IRB. Each requires approval of both the protocol and the consent form before anyone is enrolled, and IRB review and approval of any amendment before its changes are implemented.